An engineering manager, Leah, is introducing Claude Code to a team of six with different schedules and no training budget. She had planned to write her own tutorial and answer every question herself. Two existing resources cover that ground. Claude Academy, at academy.claude.com, offers free self-paced courses, and one of them is Claude Code 101 (https://academy.claude.com/courses/claude-code-101). Each developer can work through it whenever time allows. For community tips and support, team members can join Anthropic's Discord server at https://www.anthropic.com/discord. Leah can also remind them that help is available inside Claude Code itself, by typing `/help` or asking a "how do I" question at the prompt.